**A typo in your values file for cma-sandboxes**

If a key in the values file you pass to the `cma-sandboxes` Helm chart from anthropics/anthropic-cli is misspelled, the chart refuses it. Writing `platfrom` where `platform` was meant is an example of such a mistake. The refusal comes from the chart's `values.schema.json`. To find the correct spelling and the meaning of any setting, consult `values.yaml`, where all of them are documented.